After an acquisition, a receipt-scanning company inherits accounts with Daytona and E2B. The platform engineer must get a Claude agent's commands running on one of them and would prefer following instructions to guessing.

The relevant feature is self-hosted sandboxes in Claude Managed Agents, in beta with the `managed-agents-2026-04-01` header. A worker process claims queued sessions, runs each tool call locally, and posts the result back. Eleven providers publish guides for their own platforms: AWS Lambda MicroVMs, Blaxel, Cloudflare, Daytona, E2B, Fly.io, GKE Agent Sandbox, Modal, Namespace, Superserve, and Vercel.

Both inherited vendors are on that list, so the engineer can start from either guide. A vendor missing from the list would not be ruled out, because Anthropic's self-hosted sandboxes documentation describes how to build a worker on any sandboxing platform.